A freelance mobile developer has been hired by a tutoring company that wants students to enter Zoom lessons from inside its own Android app. She uses Claude and wonders whether any ready-made guidance exists for this job.

The Zoom plugin for Claude includes a file on that subject, the Meeting SDK Android Guide. The plugin is partner-built, lives in the GitHub repository anthropics/knowledge-work-plugins, and helps with planning, building and debugging Zoom integrations. Inside the plugin's directory, `partner-built/zoom-plugin`, the guide is at `skills/meeting-sdk/android/android.md`.

Its scope is integration of the Zoom Meeting SDK (software development kit) on Android. It covers the default UI (user interface), custom UI, authentication, starting and joining meetings, and in-meeting feature modules. Letting students join a lesson falls under starting and joining, so her project is within that scope.